Information about models can be fetched through the beta part of the Anthropic Python SDK either for a single model or as a list. A GET on /v1/models/{model_id} gives a `BetaModelInfo` for the requested ID, while a GET on /v1/models gives a `SyncPage[BetaModelInfo]`. The method for the single lookup is `client.beta.models.retrieve`, and the method for the listing is `client.beta.models.list`.

```python
client.beta.models.retrieve(model_id) -> BetaModelInfo
client.beta.models.list(**params) -> SyncPage[BetaModelInfo]
```